**Decision Guide: Finding the Right nCino Mortgage Admin MCP Tool**

Administrators who manage nCino Mortgage users and org structure from Claude do so with nCino Mortgage Admin MCP, a plugin listed in the Claude marketplace on claude.com. The questions below sort some of its tools by the subject that appears in their names.

**Does the task concern a team member?** Look to `ncino_mortgage_create_team_member` and `ncino_mortgage_get_team_member` for create and get, to `ncino_mortgage_change_team_member_org` for an org change, and to the pair `ncino_mortgage_disable_team_member` and `ncino_mortgage_enable_team_member`.

**Does it concern a state license?** First decide whether the license is a loan officer's or an organization's, because the plugin covers both with separate tools.

- For a loan officer: `ncino_mortgage_create_loan_officer_state_license`, `ncino_mortgage_get_loan_officer_state_license` and `ncino_mortgage_list_loan_officer_state_licenses`.
- For an organization: `ncino_mortgage_create_organization_state_license` and `ncino_mortgage_get_organization_state_license`.

**Does it concern an organization itself?** The names to know are `ncino_mortgage_create_organization` and `ncino_mortgage_get_organization`.

**Is it about the company or a job?** The plugin includes two further get tools, `ncino_mortgage_get_my_company` and `ncino_mortgage_get_job`.

The security description does not vary by tool group, since the marketplace listing gives it for the whole plugin. The listing calls nCino Mortgage Admin MCP permission-aware and fully audited, and says that it is secured with OAuth 2.0 and PKCE.